Ruby code has a specific window for altering tool output under the Claude SDK's beta tool runner: after `runner.next_message` has returned and before the following request goes out. No hook hands the results over, because the runner adds them to the conversation on its own. They can be found as the final, user-role message in the runner's parameters, reached with `runner.params[:messages].last`, and modified there.